`computer_toolset_20260801` is the toolset that Claude Haiku 5.5 needs for computer use on two platforms: the Claude API and Google Cloud. The requirement is one of the model's breaking changes. An application whose computer use code was written for Claude Haiku 4.5 has to adopt this toolset on those platforms when it switches to Claude Haiku 5.5.